**Q: Budget season. Our receipt-reading app is leaving Claude Opus 4.1 for Claude Opus 5.6, and it sends both text and scans. Which side of token usage could grow?**

Both. The tokenizer changed, so the same text can take up to about 35 percent more tokens on Claude Opus 5.6. Images can grow more sharply: high-resolution image support is automatic, and a full-resolution image can use about three times as many tokens. These increases also apply if you start from Claude Opus 4.6 or Claude Opus 4.5.

The image side is the one you can trim directly. Where a scan doesn't need the extra detail, downsample it before sending. Claude Opus 5.6 costs less per token than Claude Opus 4.1, so your forecast should account for both the lower price and the higher counts.